**Beta-namespace types on both ends of a Go tool run**

Beta-namespace types are the ones the Anthropic Go SDK's beta tool runner uses for what goes in and what comes out. Input is a `[]anthropic.BetaMessageParam`, assembled with `NewBetaUserMessage` and `NewBetaTextBlock`. Output text is matched as `anthropic.BetaTextBlock`, and the similarly named `TextBlock` is the wrong type here.

```go
messages := []anthropic.BetaMessageParam{
    anthropic.NewBetaUserMessage(anthropic.NewBetaTextBlock("Is it sunny in Lisbon?")),
}

// after the run
switch block := block.AsAny().(type) {
case anthropic.BetaTextBlock:
    fmt.Println(block.Text)
}
```